**Forum Thread: "Why does the MCP proxy image appear twice in my compose file?"**

**Question.** I got into the MCP tunnels research preview on Claude Platform and I'm reading the Docker Compose file for programmatic access. The `setup` and `mcp-proxy` services list an identical `us-docker.pkg.dev/anthropic-public-registry/images/mcp-proxy` image with the same SHA-256 digest. Is that a copy-paste mistake? And is it safe to run `setup` again?

**Accepted answer.** The repetition is intended. One image serves both roles, and these lines are what turn it into the setup component:

```yaml
entrypoint: ["/setup"]
command:
  - init
  - --api-url=https://api.anthropic.com
  - --output=dir:/data
  - --token-version=1
volumes:
  - ./data:/data
profiles: ["setup"]
```

Notice that the volume has no `:ro` suffix, unlike the proxy's mount of the same directory. When `init` runs, it authenticates with Workload Identity Federation, gets the tunnel token, creates a CA plus a server certificate, and registers that CA with Anthropic.

You launch it yourself. First export the federation rule ID and organization ID that you noted down earlier, along with `ANTHROPIC_IDENTITY_TOKEN` (an OIDC JWT from the host's identity provider):

```bash
export ANTHROPIC_FEDERATION_RULE_ID=fdrl_...
export ANTHROPIC_ORGANIZATION_ID=00000000-0000-0000-0000-000000000000
docker compose run --rm setup
```

As for repeating it: a second run reuses the tunnel ID and CA it finds in `data/`, and you will not end up with another tunnel.

**Reply.** One caveat to that. If `data/` is empty or you've changed `TUNNEL_ID`, setup does generate and register a fresh CA. Active certificates are capped at two, so check the Console and revoke one beforehand if both slots are in use.